To have each speaker turn of a meeting transcript, or each item of a list, act as its own citable unit in the Claude API, the text has to skip automatic sentence splitting. Plain text and PDF documents are always chunked into sentences. The document type that avoids this is custom content: the API adds no chunking to the blocks provided, and citations identify them by block index, counting from 0. It also fits specially formatted material and any need for finer citation granularity.